**`bundles.domains.retrieve` for Claude Tag (Anthropic TypeScript SDK, beta)**

`client.beta.organization.claudeTag.bundles.domains.retrieve` fetches a single domain belonging to a Claude Tag bundle. The domain's ID, `domainID`, comes first, followed by a parameters object. Under the hood this beta method performs GET /v1/organizations/claude_tag/bundles/{bundle_id}/domains/{domain_id}, and its return type is `BetaClaudeTagBundleDomain`.

```ts
// GET /v1/organizations/claude_tag/bundles/{bundle_id}/domains/{domain_id}
// -> BetaClaudeTagBundleDomain
client.beta.organization.claudeTag.bundles.domains.retrieve(domainID, { ...params })
```